# Self-test: operating a Claude Enterprise MCP tunnel on Kubernetes

Try each scenario before reading its answer. CA means certificate authority.

**1. On Argo CD 3.1 or later, a teammate writes a chart version in `targetRevision`. Is the chart pinned?**
No. Argo CD then deploys whichever chart the registry serves. The field needs the verified digest:

```yaml
source:
  repoURL: oci://us-docker.pkg.dev/anthropic-public-registry/charts/tunnel
  path: .
  targetRevision: <chart-digest>
```

Helm has a matching trap with an empty digest, so a script that supplies one must stop when it is blank.

**2. How do you pin on an Argo CD release before 3.1?**
Its `chart` field accepts a version only. Copy the verified chart to a registry you control, one with immutable tags, and give the exact version.

**3. A team using the Setup token option wants to run `kubectl apply -f rendered.yaml` on the output of `helm template`. Can it?**
No. That command and Kustomize both require **Your own server certificate**. Teams with that option apply the file and then run `kubectl -n mcp-tunnel rollout status deployment/mcp-tunnel`.

**4. After a setup token is revoked, whose CA fingerprints do you print?**
Those of all the tunnel's installs, stopped ones and ones sharing a cluster or host included. Helm installs each use their own name and cluster context, and Docker Compose installs each use their own deployment directory. An added host has the CA of its first host, and a forward proxy's CA isn't expected in the list.

**5. Nobody recognizes a CA on the tunnel's page. What follows?**
Work with an Owner through the procedure for revoking an unused certificate, which begins by excluding an old CA that an install still serves. If the CA is still unexplained, also respond to a compromised MCP tunnel, even when the Owner has revoked that CA.